Comma-separated lists work in most Claude Code hook matchers, but two events accept only the pipe between alternatives. For them, exact matching is limited to letters, digits, underscores, and `|`, so a comma, space, or hyphen sends the value down the regular-expression path. Those events are `StopFailure` and `FileChanged`. The second is unusual in another way: its matcher lists literal filenames such as `.envrc|.env`, and its watch list isn't built by the usual matcher rules.

```json
{
  "hooks": {
    "StopFailure": [
      {
        "matcher": "rate_limit|server_error",
        "hooks": [
          { "type": "command", "command": "/path/to/alert.sh" }
        ]
      }
    ]
  }
}
```